Any work on skill versions in Claude Platform starts by naming the skill that owns them. Whether the goal is to add a version, see the list of versions, fetch one or remove one, the skill ID comes before the word `versions` in the URL. For `skill_abc123`, all such requests start with `/v1/skills/skill_abc123/versions`. The general form, `/v1/skills/{id}/versions`, opens the paths of Create Version, List Versions, Get Version and Delete Version in the Skills API.